Two containers at a ski-rental booking company share one environment file. The chatbot needs the key in it; the new reporting container was given an admin token as well, but it behaves as though the token had never been supplied.

The cause is precedence. When `ANTHROPIC_API_KEY` and `ANTHROPIC_AUTH_TOKEN` are both set, the Anthropic SDK and the `ant` CLI use the key, and the access token is ignored. The reporting container, which calls the Usage and Cost Analytics API (in beta), must have only the token:

```bash
export ANTHROPIC_AUTH_TOKEN="<access token>"
unset ANTHROPIC_API_KEY
```

If the team instead authenticates the report with a key, such as a Console Admin API key for its Claude Console organization, it sets `ANTHROPIC_API_KEY` to that key. The choice is one variable or the other: `ANTHROPIC_API_KEY` for a key, `ANTHROPIC_AUTH_TOKEN` with the key unset for a token.